`actor_ids[]=apikey_...` is the narrower of two ways to filter by a key's ID in Claude's Usage and Cost Analytics API (beta). It keeps only requests attributed to the key itself, as happens with a legacy workspace key. `api_key_ids[]=apikey_...` keeps every request the key authenticated, no matter which identity gets the attribution.

```text
actor_ids[]=apikey_01Rj2N8SVvo6BePZj99NhmiT
api_key_ids[]=apikey_01Rj2N8SVvo6BePZj99NhmiT
```

The first line asks who the request is credited to, and the second asks which key was used.